Before planning where to run an agent, a developer can narrow the choice to two supported platforms, with beta status on both: the Claude API and Claude Platform on AWS. The choice of model leaves the status unchanged too, since visual building in the Claude Console is in beta for every model. These availability terms describe Claude Managed Agents and its Console agent builder.